A protocol writer who needs to say how investigators report unanticipated problems (UPs), and how quickly, has a designated place for it in the NIH/FDA clinical trial protocol template. That template ships with the clinical-trial-protocol skill in the anthropics/healthcare repository that Anthropic publishes on GitHub. Investigator reporting duties, the reporting procedures and their timeframes all go under heading 8.4.2, titled "Unanticipated Problem Reporting".